After a survey closes, a team may want slides, a written report and a workbook that all agree with one another. Giving the Claude app a single CSV of several hundred responses can yield the whole set. The Excel workbook carries raw data and analysis tabs, the PDF report carries the executive summary and recommendations, and the PowerPoint carries key findings with visualizations. Office and Google Workspace open them directly. Producing coordinated outputs from one dataset is a use of Claude's file creation.